Podcast guests keep complaining that a recording-studio web app picks the laptop microphone instead of the one on their desk. The app's developer needs a settings menu where guests choose their own camera, microphone and speaker. In the Zoom Video SDK for Web, both the listing and the switching happen on the media stream, `stream`, returned by `client.getMediaStream()` after joining. The Zoom plugin's video-sdk/web skill, a partner-built skill in Anthropic's knowledge-work-plugins repository, shows two steps: fetch the available devices, then switch by passing the chosen device's ID.

```javascript
// Get available devices
const cameras = stream.getCameraList();
const mics = stream.getMicList();
const speakers = stream.getSpeakerList();

// Switch devices
await stream.switchCamera(cameraId);
await stream.switchMicrophone(micId);
await stream.switchSpeaker(speakerId);
```

He fills three dropdowns from the lists and calls the matching awaited switch method when a guest picks an entry.